Two vaults, one session: Claude Managed Agents allows that combination in the Go SDK's beta API. Imagine an agent that declares both a GitHub and a Slack MCP server, with the credentials for each server URL kept in a separate vault (a vault being the store for MCP credentials). The session request lists both vault IDs as strings in one slice, and the field of `anthropic.BetaSessionNewParams` that accepts this slice is `VaultIDs`.

```go
params := anthropic.BetaSessionNewParams{
    Agent:         anthropic.BetaSessionNewParamsAgentUnion{OfString: anthropic.String(agent.ID)},
    EnvironmentID: environment.ID,
    VaultIDs:      []string{githubVault.ID, slackVault.ID},
}
session, err := client.Beta.Sessions.New(ctx, params)
```